Each turn after the first needs to tell the Claude API which earlier response to compare against when you are using cache diagnostics to investigate prompt cache misses. Carry the latest response's `id` forward into the next request. The first turn has no such `id`, so it sends a null value purely to opt in. Both values go in the same field, `previous_message_id`, shown here with the Python SDK, where `r1` is the first response:

```python
diagnostics={"previous_message_id": None}   # turn 1
diagnostics={"previous_message_id": r1.id}  # turn 2
```